**Automatic release (CLI version bump)**

The automatic release is the most common release path for the Claude Agent SDK for Python. Every bump of the bundled Claude Code CLI version automatically produces a new SDK patch release. The process starts when a commit that updates `_cli_version.py` is pushed to `main` with a message of this form:

```
chore: bump bundled CLI version to X.Y.Z
```